A first modernization target has to balance two qualities: enough complexity to show what AI can do, and enough isolation that problems leave core operations untouched. A peripheral integration service, a standalone calculation engine or a batch reporting module can fit this low-risk, high-visibility profile. Alongside the selection, teams analyze program flows, map data dependencies and record the business rules buried in legacy subroutines, work termed "code archaeology." These activities fill weeks 1-2 of the example timeline in The Code Modernization Playbook by Anthropic.